**What should the Entra issuer record look like, and can two tenants share one?**

*Our AKS clusters use Entra Workload Identity in two Microsoft Entra tenants, and both need the Claude API. How does Anthropic get the signing keys?*

Use discovery mode. Entra publishes an OIDC discovery document at the tenant-specific issuer URL, so the federation issuer (Anthropic's record of a trusted token issuer) sets `jwks` to `discovery`. Sharing isn't possible: every Entra tenant that you federate needs an issuer record of its own, so you will register two. For v2.0 tokens on the AKS path, a record looks like this:

```json
{
  "name": "azure-prod-tenant",
  "issuer_url": "https://login.microsoftonline.com/<TENANT_ID>/v2.0",
  "jwks": { "type": "discovery" },
  "max_jwt_lifetime_seconds": 7500
}
```

These values work in the Claude Console's **Connect workload** wizard or through the Admin API.